No API keys need to be pasted to give Claude phone calling, transcription and narration through one voice AI plugin in the Claude marketplace. The user instead goes through an OAuth sign-in a single time, and can sign up with Google or GitHub during that same flow. This is how the listing describes connecting the Speko plugin.